A skill named `code-review` replaces the built-in `/code-review` command in Claude Code. It can be either a project skill or a personal skill. The built-in command is a bundled skill whose instructions are part of Claude Code and have no `SKILL.md` file to edit, so writing your own skill under this name is how you substitute different instructions. Claude Code has rules for resolving skills that share a name.